**Q: Only about one turn in ten of my agent follows a long wait. That's far too rare to justify the pricier 1-hour prompt cache, isn't it?**

One in ten is well past the measured break-even, the share of paused turns at which the 5-minute and 1-hour cache settings cost the same. On a 20-issue triage job on the Messages API, Anthropic found a median of about 3.3% of turns on Claude Sonnet 5, 3.1% to 3.2% on Claude Opus 5.5 (at `medium` and `high` effort), and about 3.1% on Claude Sonnet 5.5. That is roughly one turn in 30. The pauses that count are those that outlast the 5-minute cache. Each session's figure was computed from its turn-by-turn context sizes, so yours can differ.